User profiles on Claude Platform narrow the possible reach of a safety enforcement action. A user profile represents one end customer, meaning a person or company that uses Claude through a developer's product. If each end customer has one, a restriction or a ban can apply to that single profile instead of the developer's whole organization. When the action does land on one profile, requests from the other end customers are unaffected.